Lin inherited a developer-tools company's blog, where headings jump levels, links say "click here", and some images have no text description. She is drafting layout rules and doesn't want to miss a category.

Style guide enforcement in the brand-review skill, from Anthropic's Marketing plugin, covers six formatting conventions. They are heading hierarchy (when to use H1, H2 and H3), bold and italic usage, link text, image alt text requirements, code formatting for technical brands, and callout or highlight box usage.

Two of these come with a stated position. Bold is for emphasis and italic is for titles or terms, and link text is always descriptive rather than "click here". The other four are named as topics, which leaves Lin to write the specifics. Because her company is a technical brand, the code formatting item applies to her blog too.